**After a restore, will the autoscaler bring my servers back?**

*Writing a recovery runbook for self-hosted Claude Managed Agents on Kubernetes. Servers are autoscaled. My draft says: stop the servers, restore, run the normal `helm upgrade`, done. Anything wrong?*

The last step falls short. Once autoscaled servers have been stopped, the server's usual `helm upgrade` command leaves them at zero replicas. That holds whether you stopped them for a restore, a rollback or an upgrade.

Starting them takes two runs of the command in a row. The first run adds these options:

```bash
--set server.autoscaling.enabled=false --set server.replicas=2
```

The second run comes when the servers are ready and omits those options, which turns autoscaling back on. Expect the server count to drop briefly to one.